**Q: Any Cowork command for operational risk?**

Use `/risk-assessment`, which is part of the Operations plugin for Claude Cowork. It identifies operational risks, assesses them, and helps mitigate them. It is separate from `/vendor-review` in the same plugin. That skill evaluates one vendor, with risk assessment as one component next to cost analysis and a recommendation, while `/risk-assessment` is aimed at operational risks. You need the Operations plugin added in Cowork to get either one, and where an admin manages plugins it may not be available to you yet.